Where does each half of the mail login go? A developer at a boat-storage marina asks this while connecting a self-hosted Claude Managed Agents server to the office mailbox. The user name belongs in the `mail.username` setting, and the password belongs in the `CMA_MAIL__PASSWORD` environment variable. Setting only one of them is a settings error, and the server log says which is missing.

- `mail.username is set and the mail password is not`: set `CMA_MAIL__PASSWORD`, or remove `mail.username`.
- `the CMA_MAIL__PASSWORD environment variable is set and mail.username is not`: set `mail.username`, or remove the variable.

Either case clears by supplying the absent half or by deleting the half that's present. The `check-mail` command reports both messages as well, and the server is restarted once the pair is consistent.